A factory's maintenance-log summarizer gets its identity token from an older system that issues new ones infrequently, and the team cannot speed it up. Renewals of Claude API access keep failing with `jti_reused`.

In Workload Identity Federation, which exchanges an identity provider's JWT for a short-lived Anthropic token, JWTs carrying a `jti` claim are single-use by default. The preferred fix is to supply a new JWT before each refresh. When the token source cannot rotate that often, the last resort is to disable `check_jti` for that federation issuer, the `fdis_...` resource that registers the identity provider with the organization.

The change reaches beyond this one workload. Because `check_jti` is disabled per issuer, replay protection disappears for every federation rule on that issuer. The team should review which other rules and workloads depend on the issuer before turning the check off.